During an on-call shift, a site reliability engineer reads a ticket that mentions a single delivery destination by its identifier. She wants to look at that one record without going through everything her organization has registered.

The Claude API's beta organization Webhooks API has an operation for this, called Get Organization Webhook Endpoint. It retrieves one organization webhook endpoint by its ID, which goes into the path in place of `{webhook_endpoint_id}`:

```
GET /v1/organizations/webhooks/{webhook_endpoint_id}
```

The ID segment is what separates this call from the list operation. A GET to `/v1/organizations/webhooks` with no ID lists the organization's webhook endpoints, while a GET with the ID appended retrieves the specific endpoint. Since the ticket already gives her the identifier, she can make the single-endpoint request directly.